# Elicitation, channels and Remote Control in Claude Code: three ways input reaches a session

Claude Code releases 2.1.76, 2.1.79 and 2.1.80 each opened another route into a running session. The routes differ in who uses them and what travels along them.

With MCP elicitation, added in 2.1.76, an MCP server asks a question. Partway through a task, the server can request structured input, and Claude Code presents an interactive dialog holding form fields or a browser URL. A response then goes back. The hooks `Elicitation` and `ElicitationResult`, from the same release, can intercept that response and override it before it is sent.

With channels, an MCP server delivers a message. Version 2.1.80 added the `--channels` flag, which allows MCP servers to push messages into the session. The flag was released as a research preview.

With Remote Control, the user moves to another device. Version 2.1.79 brought `/remote-control` to VS Code. The command bridges the session to claude.ai/code, where it can be continued from a browser or a phone. The same release added a sign-in option: the `--console` flag on `claude auth login` authenticates with Anthropic Console, which uses API billing.

| Route | Release | Used by | Entry point |
|---|---|---|---|
| Elicitation | 2.1.76 | MCP server requesting input | Interactive dialog |
| `/remote-control` in VS Code | 2.1.79 | User on a browser or phone | claude.ai/code |
| Channels (research preview) | 2.1.80 | MCP server pushing messages | `--channels` |